A chess-coaching app checks prompt reuse on only every tenth request, as a spot sample, pointing each check at the response that came just before. Every sample says the earlier message can't be found, and the developer starts hunting for a prompt bug.

In cache diagnostics on the Claude API, `previous_message_not_found` means no stored fingerprint (the hashes and token-count estimates used for comparison) exists for the supplied `previous_message_id`. It is not evidence that the request changed. Typically the previous request omitted the `diagnostics` object, came from a different workspace, or was sent too long ago. The first cause applies here, because the API stores a fingerprint only for requests that include the object. The app should send `diagnostics` on every turn, starting with `"previous_message_id": null`, and keep consecutive turns close together in time.